**Q: I changed which members are enabled in my browser and computer toolsets. Do I have to redo the arithmetic by hand to know the new token count?**

No, the Claude API gives you two better options for both `computer_toolset_20260801` and `browser_toolset_20260801`.

Before sending, use the token counting endpoint, which estimates a request's input tokens, tools included. After sending, check the `usage` object in the response, which reports the exact count for that request.

The published overheads, about 4,500 tokens for the computer toolset and about 6,600 for the browser toolset, are approximations for default members. They shift with the model (Claude Sonnet 5 runs slightly higher than other supported models) and with members you disable through `configs`. Treat the endpoint's number as a forecast and `usage` as the actual figure.